**Q: Chatty question, sorry! We stopped re-rendering our system prompt each turn and quit trimming old tool results for Claude Haiku 5.5. What's the "after" run supposed to look like?**

It's Arm 3 of the three-arm protocol used to validate a preserved-thinking migration against an eval. Take the harness with your fixes applied, feed it the same frozen inputs as the other arms, and set `drop_block` again, as in Arm 2 (the unfixed harness, where it lives in the eval runner's configuration and never in production code).

Claude Haiku 5.5 binds each `thinking` block to the conversation before it. Under `drop_block`, any history edit you missed costs the later reasoning instead of failing the request, so Arm 3 produces a drop count you can set beside Arm 2's.